**Skill progress and skill suggestions in Claude Code 2.1.0**

Skills received two usability improvements in Claude Code 2.1.0, released January 7, 2026. First, a running skill began to show its progress, displaying each tool use as it happened. Second, skill suggestions were changed to give priority to the skills that had been used recently and the ones used frequently.